# The `ce-project-tags-2026-10-09` beta header

`ce-project-tags-2026-10-09` is the beta value that every call to the Claude API's Get Project Tag Key endpoint (`GET /v1/organizations/apps/project_tag_keys/{project_tag_key_id}`) must send, in this form:

```
anthropic-beta: ce-project-tags-2026-10-09
```

The SDKs and the `ant` CLI attach the header automatically. Omitting it produces a `404`. The endpoint fetches one tag key defined by the organization in claude.ai and belongs to the project tags Admin API, which is in beta for eligible Claude Enterprise organizations.